`ant messages create` is the `ant` CLI command that sends a Claude Messages API request. The flags `--model`, `--max-tokens` and `--message` describe the request, as in this call to Claude Opus 5.6:

```bash
ant messages create \
  --model claude-opus-5-6 \
  --max-tokens 1024 \
  --message '{"role": "user", "content": "Hello, Claude"}'
```

Repeating `--message` supplies several turns. The command also takes the request as YAML in a heredoc opened with `ant messages create <<'YAML'`, using the keys `model`, `max_tokens` and `messages`.